**The Claude Security check passed on my draft PR and on a Dependabot PR. That means both were scanned and came back clean, right?**

Not if you use the sample workflow from the Claude Security plugin's GitHub Actions guide. With that workflow, both kinds of pull request pass without being scanned.

A draft pull request from a branch of your repository passes with no scan until you mark it ready for review, so the pass on your draft says nothing about its code yet. A pull request from Dependabot also passes with no scan, and you have to review its changes yourself.

Forks behave differently: by default, the plugin's GitHub Actions job fails for a pull request from a fork.